**I'm a biostatistician looking over a colleague's draft. If she skipped the optional settings in the clinical-trial-protocol skill, did the calculator run at 5% alpha and 80% power?**

Yes. When the user supplies no values, the clinical-trial-protocol skill in Anthropic's anthropics/healthcare repository passes three defaults to `sample_size_calculator.py`: `--alpha` 0.05, the Type I error rate of 5%; `--power` 0.80, or 80%; and `--dropout` 0.15, an expected dropout rate of 15%. The same three defaults apply to continuous endpoints (`--type continuous`) and binary endpoints (`--type binary`).

```bash
  --alpha [user provided or 0.05] \
  --power [user provided or 0.80] \
  --dropout [user provided or 0.15] \
```

Any value your colleague did provide replaces the corresponding default.